Two AWS routes to Claude are open to an agency building a product-description writer for a shoe retailer. The project lead asks a direct question before choosing: who actually handles the prompts and the replies in each case?

With Claude in Amazon Bedrock (`bedrock-mantle`), AWS operates the stack and is the data processor, and Anthropic does not retain inference inputs or outputs. That is the option when AWS has to be the sole data processor. It serves the Messages API at `/anthropic/v1/messages`, and features follow the Amazon Bedrock release schedule.

With Claude Platform on AWS, Anthropic runs the stack and is the data processor for inference inputs and outputs, while AWS processes billing and identity metadata. Features typically arrive the same day as on the Claude API, with some limitations. The data retention requirement for Covered Models applies on both platforms.